writing-hookify-rules is a skill included in the Hookify plugin for Claude. According to its description, it should be used when the user asks to "create a hookify rule", "write a hook rule", "configure hookify" or "add a hookify rule". It also applies when the user needs guidance on hookify rule syntax and patterns. Hookify rules are markdown files with YAML frontmatter that warn about or block unwanted behaviors.